**`create_calendar_event`: signature, docstring and return value under `@beta_tool`**

`create_calendar_event` is an example tool for the Anthropic Python SDK's beta tool runner, which executes Claude's tool calls automatically. It takes three strings and two parameters that default to `None`. The docstring opens with a one-line description and lists each parameter under `Args:`. The function returns a JSON string.

```python
@beta_tool
def create_calendar_event(
    title: str,
    start: str,
    end: str,
    attendees: list[str] | None = None,
    recurrence: dict | None = None,
) -> str:
    """Create a calendar event with attendees and optional recurrence.

    Args:
        title: Event title.
        start: Start time in ISO 8601 format.
        end: End time in ISO 8601 format.
        attendees: Email addresses to invite.
        recurrence: Dict with 'frequency' (daily, weekly, monthly) and 'count'.
    """
    if attendees and len(attendees) > 10:
        raise ValueError("Too many attendees (max 10)")
    return json.dumps({"event_id": "evt_123", "status": "created", "title": title})
```